Someone with a Pro, Max, Ultra, Team, or Enterprise subscription who wants to run Cowork tasks on a computer can get Claude Desktop from claude.com/download, the same address used for updating it. The app covers macOS, Windows, and Linux (beta), and all five paid plans can use Claude Cowork in it. Without a paid plan, Cowork is not available.